`InputResponseRequestParams` is a request params interface among the common types of the Model Context Protocol (MCP) 2026-07-28 schema. Its one required field is `_meta`, a `RequestMetaObject` inherited from `RequestParams`. It adds two optional fields: `inputResponses`, of type `InputResponses`, and `requestState`, a string.

```typescript
interface InputResponseRequestParams {
  _meta: RequestMetaObject;
  inputResponses?: InputResponses;
  requestState?: string;
}
```